A software engineer has a working demo of an AI agent for care providers. Her trouble is the next step: getting it into daily use, where mistakes matter and customers have to believe in it. She would like to hear from someone who has made that move, failures included.

Anthropic offers an on-demand webinar on this, titled "From 0 to 1: How Zingage Built AI-Powered Home Care on Claude." In it, Victor Hunt, co-founder and CEO of the home care platform Zingage, explains how his company architected and deployed Claude from prototype to production in regulated healthcare. He covers what worked, what didn't, and how the team built trust in a high-stakes care delivery context. The account fits her problem because Zingage's deployment reached 400+ agencies.